**My TypeScript service runs locally, in a job outside Google Cloud that has a key file, and in production on Google Cloud. Does each need separate auth code for Claude Models on Google Cloud (Anthropic managed)?**

One version works everywhere. The beta `AnthropicGoogleCloud` client from `@anthropic-ai/google-cloud-sdk`, like the platform's other SDK clients, obtains a Google access token through Application Default Credentials. Only the origin of the credential changes:

- **Laptop:** run `gcloud auth application-default login`.
- **Key file:** set `GOOGLE_APPLICATION_CREDENTIALS`.
- **Google Cloud:** the attached service account is used.

Application Default Credentials also covers service account impersonation and Google's Workload Identity Federation. Whichever identity ends up calling must hold the IAM role `roles/claude.user` on the project.

```typescript
import { AnthropicGoogleCloud } from "@anthropic-ai/google-cloud-sdk";

// Project and workspace ID come from environment variables
const client = new AnthropicGoogleCloud();
```